"The operator answered yes, so why was the action refused?" A developer at a print shop has wired a chat prompt into her desktop agent, and her approval function hands back the operator's reply as the string `"yes"`.

In the beta computer toolset of the Anthropic TypeScript SDK (`computer_toolset_20260801`), the `confirm` option is a callback asked before each call runs. Only `true` approves the call. Any other answer refuses it, and so does an exception. She needs to convert the reply to a boolean. To choose the wording of a refusal, she throws `ToolError` from `@anthropic-ai/sdk/helpers/beta/toolsets`:

```ts
export async function confirm(ctx: BetaComputerConfirmContext): Promise<boolean> {
  const reply = await askOperator(ctx); // her own prompt
  if (reply === 'yes') return true;
  throw new ToolError('The operator declined this action.');
}
```

Her prompt should show the tool and its input with every invisible character escaped.